`description`, `argumentHint`, `model`, and `allowedTools` are the optional fields of an entry in the `commands` object map of a Claude Code `plugin.json`. `description` is a string shown for the command. `argumentHint` is a string displayed after the command name, such as `[file]`. `model` is a string giving the command's default model. `allowedTools` is an array of strings listing the tools the command may use without prompting.

```json
{
  "commands": {
    "status": {
      "source": "./commands/status.md",
      "description": "Show the current deployment status",
      "argumentHint": "[env]"
    }
  }
}
```